A TypeScript error on `content[0].text` after a Claude API call comes from reading `.text` without first establishing that the block is a text block. The fix is to loop over the blocks and narrow each one by its `.type` field. Narrowing is required because the TypeScript SDK types `response.content` as an array of a discriminated union, `ContentBlock[]`.

```typescript
// response is the result of client.messages.create
for (const block of response.content) {
  if (block.type === "text") {
    console.log(block.text); // allowed after narrowing
  }
}
```